**Directory connectors and custom connectors**

Directory connectors are the MCP servers listed in the Connectors Directory, the catalog that serves claude.ai, Claude Desktop, Claude Mobile, Claude Code, and Cowork. Custom connectors are Claude's other kind of connector, labeled as custom instead of appearing as a named directory listing. Both kinds run on the same infrastructure in Claude, so a directory listing doesn't put a connector on a separate system.